**Self-hosted runner changes in Claude Code 2.1.340**

The self-hosted runner received a breaking change in Claude Code 2.1.340. Sessions use the cloud provider and the sign-in command found in `managed-settings.json`, and that usage goes on the operator's own cloud bill. The changelog warns operators to delete any unwanted ones from that file before updating. Separately, the orchestrator began deleting the files it wrote to `--debug-dir` when it exits.